**Making a Claude Office add-in export survive a rebuild**

An export of Claude Office add-in data is erased together with the data it copied if it stays on a device that is then rebuilt, reimaged or has its profile cleaned up. The remedy is to transfer the folder off the machine beforehand, to storage readable only by those who need it. This step is necessary with the example commands in Anthropic's `claude-for-msft-365-install` plugin, because they write within the user's own profile: to `$env:USERPROFILE\claude-export` on Windows and to `~/claude-export` on macOS.